To find which OAuth scope a Zoom API call needs for Digital Signage or for Zoom Rooms background images, a developer can check the Zoom Rooms Content table in the Zoom plugin's oauth skill. The scopes there share one shape, `zoom_rooms:<action>:<resource>:<admin|master>`, as in `zoom_rooms:read:background_library_content:admin`. That table belongs to the plugin's granular scopes reference, found in anthropics/knowledge-work-plugins at `partner-built/zoom-plugin/skills/oauth/references/granular-scopes.md`.